The `delete` method under `client.files` clears an unneeded file from the Files API in a single awaited call of the Claude API TypeScript SDK (0.119.0 or later, no beta header). There is no charge for it. Left alone, a file persists, unless its upload set the optional expiry through `expires_in_seconds`.

```typescript
await client.files.delete("file_011CNha8iCJcU1wXNR6q4V8w");
```

The string argument is the ID of the file being removed.